The data handling terms for mid-conversation system messages name one applicable endpoint: `/v1/messages` with `role: "system"` messages. These messages are system instructions that a developer appends to the `messages` array of the Claude Messages API partway through a conversation. For that endpoint, the HIPAA status is Eligible. The zero data retention status is also Eligible, although restrictions apply to the models designated as Covered Models.